A legacy codebase may express one rule in several different files. Anthropic's code-modernization plugin merges those repeats into a single rule, and the total count of rules it extracts tracks how large the code is. The changelog for release 1.0.0 of the plugin, kept in the anthropics/claude-plugins-official repository, names this behavior "proportional rule extraction."